Within Anthropic's knowledge-work-plugins repository, the cowork-plugin-customizer skill's search-strategies reference treats team conventions as an organization value to discover during plugin customization. It suggests two searches:

```
"story points" OR "estimation"
"workflow" OR "ticket status"
```

Beyond those queries, the reference says to look for engineering process docs.